The code execution tool holds stable status in the Claude API, and `code_execution_20250825`, `code_execution_20260120` and `code_execution_20260521` all work with no `anthropic-beta` header. This Python SDK call sends none:

```python
client = anthropic.Anthropic()

response = client.messages.create(
    model="claude-opus-5-6",
    max_tokens=4096,
    messages=[{"role": "user", "content": "Use the code execution tool to calculate the mean of [2, 4, 6]"}],
    tools=[{"type": "code_execution_20250825", "name": "code_execution"}],
)
```

Requests that carry one of the legacy code execution beta headers are still fine, since those headers remain valid opt-ins.